**Q: Once I generate a share link for my in-development Zoom Team Chat app, anyone who has it can install the app, including a friend at another company. Correct?**

That is not correct. The Zoom plugin's Team Chat setup guide, in the anthropics/knowledge-work-plugins repository, notes that beta apps can only be installed by members of the developer's Zoom account, and it calls this a security restriction. A friend who isn't a member of your Zoom account can't install it.

For teammates who are on your account, open the app's **Local Test** page and do the following:

1. Go to the **Authorization URL** area.
2. Click **Generate**.
3. Click **Copy**.
4. Share the URL with your team members.